**Q: What can I listen for in the Zoom Cobrowse SDK, and how do I hook up a listener?**

Five events are documented in the Cobrowse SDK API reference of the partner-built Zoom plugin, in Anthropic's knowledge-work-plugins repository: `sessionStarted`, `agentJoined`, `agentLeft`, `sessionEnded` and `error`.

Each is subscribed to the same way. Call `on` on the `ZoomCobrowse` instance, giving the event name as a string and then a callback, in the pattern `cobrowse.on('<eventName>', callback)`. For example:

```javascript
cobrowse.on('agentLeft', (agent) => {
  // Agent disconnected
});
```

Two of the five events concern the session, two concern the agent, and one reports errors.